# Worked Example: Following an Incident with the incident.io Plugin

This example walks through the four prompts that the Claude marketplace listing gives for the incident.io plugin. The plugin bundles the official incident.io MCP server, and OAuth authentication takes place on first use.

**Responding.** The checkout flow starts failing, and an engineer writes:

> "We're seeing elevated 500s on checkout. Open an incident, page the on-call, and start a timeline."

**Checking on-call and escalations.** To learn who is responsible and who comes next, the prompt is:

> "Who's on call for payments this week, and what's the escalation path if they don't respond?"

**Investigating.** A summary request names the incident:

> "Summarize incident INC-142: what was the impact window, what did we change, and what's still open?"

**Authoring response documentation.** Past handling becomes the basis of a new document:

> "Draft a runbook for database failover based on how we handled the last two incidents."

Two of the plugin's skills relate to this kind of work. The `incidents` skill is the one for reading and changing incidents in incident.io, which includes severity, status, roles, fields, updates, channel messages and the AI investigation. When questions come up about the organisation's own systems, the `architecture` skill answers them. It covers how those systems are built and run: who owns a system, what it is, where it runs, what it depends on, what depends on it, and the real names of things.